Making cache-breaking changes right after compaction lowered cost in Anthropic's long triage-agent test on Claude Sonnet 5 with the 5-minute prompt cache. Compaction replaces a long conversation with a summary. Two arms started at low effort and made the same two changes: a switch to the default effort and one added tool. One arm made them mid-session, at requests 12 and 17. The other made both on the first request after the first compaction. The mid-session arm cost $0.20 USD more per session, with a 95% confidence interval of $0.11 USD to $0.29 USD.